A learning and development manager at a bank has rolled out an AI tool, but staff hesitate to use it. She asks what another financial firm does alongside the software to help its people get comfortable.

T. Rowe Price places its work with Claude inside a broader set of AI efforts. As described in the firm's September 10, 2026 announcement with Anthropic, those efforts include training, talent development, and responsible-use guidance. Their purpose is to help the firm's associates build confidence using AI while keeping human judgment and client focus front and center. The Claude work itself covers research and multi-step processes with Claude Cowork and tool building with Claude Code, and each application is governed by the firm's standards for responsible use.